**Q: Isn't it reasonable to size `max_tokens` from the typical turn length, plus some margin?**

For agents on the Claude API, size it for the rare long turn. `max_tokens` caps each response, and a single turn that overruns it ends the whole attempt, however short the other turns were.

Anthropic's internal repository-task benchmark shows the effect. Almost every turn finished far below 16,384 tokens: when given a higher cap, only 1.7% of Claude Fable 5.2's turns exceeded that length. Yet with the cap set to 16,384, 85% of Claude Fable 5.2's attempts were cut off. A higher cap buys room for those few turns. Use 64,000 for agentic work, or 128,000 (the maximum) when one cut-off attempt is expensive, and stream responses that large.